Broadening a Claude Tag credential's reach, or editing how it authenticates, has to come with the secret. Take a `gcp_service_account_key` credential whose `scope` you want to change: the request must carry `key` as well. Swapping one host in `allowed_hosts` for another falls under the same requirement, since the credential then matches new requests. If the secret is missing in either case, the beta Claude Tag API, open only to Claude Enterprise organizations, answers `400` with `credential_auth_required`.